`after_id`, `before_id` and `limit` are the three query parameters of the Claude API's List Workspace Members endpoint (`GET /v1/organizations/workspaces/{workspace_id}/members`), and all three are optional. Together they provide cursor pagination, in which an object's ID marks a position in the list. `after_id` returns the page right after that object, `before_id` returns the page right before it, and `limit` sets how many items a page holds.